An IT administrator at a design agency keeps a simple inventory of every add-on her colleagues install, noting what each one contains and which outside address it reaches. A designer has asked to add a presentation tool to Claude, and she needs those details for her list.

The tool is the Slideworks plugin from the Claude marketplace, and it comes with two components. One is the Slideworks connector, which connects to `mcp.slideworks.io`; that host name is the address to record. The other is a skill named `slideworks-deck`, whose description says it builds PowerPoint slides and decks with that connector. Her inventory entry can read: Slideworks plugin, connector to `mcp.slideworks.io`, skill `slideworks-deck`.